The cost spreadsheet for a noir comic-script generator multiplies all tokens by Claude Fable 5.2's price and counts declined scenes as free. Its requests name Claude Opus 4.8 as a backup, and the developer wonders whether the formula holds.

It needs two corrections. These requests use the Claude API's beta refusal fallbacks: `"fallbacks": [{"model": "claude-opus-4-8"}]` with the header `anthropic-beta: server-side-fallback-2026-07-01`. When safety classifiers decline a request on `claude-fable-5-2`, the API re-runs it on the fallback model in the same call.

First, that rescue is charged at the fallback model's own rates, here those of Claude Opus 4.8. Second, a decline that happens mid-stream is billed at normal rates, so it is not free. A decline before any output is a separate billing case that these two rules do not settle. The parameter is rejected by the Batches API and unavailable on Amazon Bedrock, Vertex AI and Microsoft Foundry.